Meeting participants as a group do not receive the messages that a Zoom App's two instances send each other, because those messages are one-to-one and not broadcast. The exchange runs between the main client instance (`inMainClient`) and the meeting instance (`inMeeting`). According to the Zoom plugin's zoom-apps-sdk skill, this is how messaging between instances behaves with the Zoom Apps SDK's `postMessage()`.